The international-expansion skill in Anthropic's employment-legal plugin supplies questions for legal to put to tax counsel. One asks whether hiring the role in the country creates a permanent establishment (PE) or taxable nexus before the company has an entity. Another asks what the exposure window is if hiring begins before the PE question is resolved. A third covers how RSUs (restricted stock units) and options are taxed there, and whether local tax counsel is needed to advise employees at grant and vesting. The last asks what intercompany services agreement a new subsidiary would need with the US parent.